**Worked example: matching a customer-facing assistant to CMA patterns**

Suppose a founder runs `/launch-your-agent` in Claude Code and describes an assistant for their customers. It should use each customer's own credentials and remember what each one prefers. The skill, which helps founders build on Claude Managed Agents (CMA), has an example bank collected on 2026-06-14 that guides Claude's response.

**Opening.** The bank tells Claude to offer the two or three closest archetypes as concrete examples. "Assistant that remembers your users" is one of the archetypes it lists.

**Preferences.** The tutorial CMA_remember_user_preferences teaches memory stores that work across sessions, using customer preference learning and recall. Because the founder's problem resembles it, the bank has Claude lift its config shape (tools, resources, event flow) rather than invent one. The link goes into NEXT-DIRECTIONS.md as further reading.

**Credentials.** The Vaults docs page gives the pattern: one vault per end user, with `external_user_id` kept in metadata. Its illustration, "Alice's Slack digest", is made up. CMA_operate_in_production covers vaults for per-end-user credentials too, alongside MCP toolsets, webhooks and resource lifecycle.

**Checking the work.** The skill's default kickoff pattern is Outcomes, a grade-and-revise loop taught in CMA_verify_with_outcome_grader.

**Later changes.** If the founder revises the agent, CMA_prompt_versioning_and_rollback shows agent versioning, regression detection, version pinning and rollback. If the job grows to need several agents, CMA_coordinate_specialist_team shows a multiagent coordinator working with three scoped specialists.